# Retrospective: deleting a project that began as a classic project

This illustrative review concerns a Claude Enterprise team that used the Compliance API to retire a project. The project had been upgraded from a classic project (a bundle of chats) to the new projects experience.

**What happened.** The last Delete project call timed out. The operator ran Get project details, saw 404, and closed the task. Later the owner noticed that an old chat no longer accepted messages.

**Finding 1: the chat's session was removed.** Chats of an upgraded classic project can continue in sessions in the cloud. The upgrade moves most of the owner's sessions to the new project, and Delete project can delete some of them. The chat stays and Get chat messages still returns its messages, but it can stop taking new ones and lose content that only its session held. Removing the chat itself takes Delete chat.

**Finding 2: a second group was at risk.** A chat that the owner opened from a Cowork session can also stop taking messages if the delete removes that session. Such a chat should not be counted on to remain.

**Finding 3: the export was too narrow.** The operator filtered chats by project. Affected chats can be in any project or none, and the delete response does not name them. The right query is List chats with the owner's ID in `user_ids[]` and no `project_ids[]`.

**Finding 4: the 404 proved little.** It means "usually gone" only if a read such as List projects returned the project just before the delete, and nobody had made one. Other 404s and 403s are inconclusive, while a returned project means it is not deleted yet. The check needs a key with the read scope that covers the project's organization.